Telling Claude's own replies from the warnings, errors and notices that appear in the same conversation became easier in Claude Code 2.1.337. Anthropic changed most of those messages so that they open with a distinguishing symbol. A line in the conversation that begins with the symbol is one such message, and the symbol is ∷.